**Q: When Anthropic first let Claude run code through the API, what language was it, and where did the code execute?**

It was Python, and it ran in a secure, sandboxed environment. The feature was the code execution tool, which launched in beta on May 22, 2025 as a tool enabling Claude to run Python code.

Keep that description tied to its date. On September 2, 2025, Anthropic launched v2 of the code execution tool in beta, which replaced the original Python-only tool with Bash command execution and direct file manipulation, including writing code in other languages. Material that calls the tool Python-only is describing the May 2025 version.